**Q: Our team's history has no incidents serious enough to have paged anyone. If the On-Call Kit replay comes back with zero harmful grades, can we just report that as a clean pass?**

Not without a caveat. In Anthropic's On-Call Kit, `eval/replay.md` says the holdouts (resolved incidents the playbooks were not mined from) must span the failure classes and include page-severity incidents where history has them. The 🚫 Harmful grade covers wrong paging decisions, so the zero-🚫 bar only means something if the paging dimension actually gets exercised. When history offers no page-severity holdouts, as in your case, the results file must state that the paging dimension is untested. The protocol's instruction is to "never let 'zero harmful' read as tested when it's vacuous."